**The in-app configuration window in Claude Desktop on 3P**

The in-app configuration window is the recommended way to configure Claude Desktop for third-party inference, a setup known as Claude Desktop on 3P. It does three jobs while an administrator fills it in. It validates each value at the moment of entry. It shows exactly which fields the selected inference provider requires. It also computes the network egress allowlist, meaning the outbound destinations to permit, for the settings that were entered. A configuration can be built, tested, and exported from inside the app.